**`loadCount`: one loader for two hooks**

`loadCount` is a JavaScript helper in the example Claude Code mod `hello-tabs`. It reads `count` from the persistent `$.store`, falls back to `0` if nothing is saved, and writes the result into reactive `$.state` with `update`. The mod calls it from both `session.start` and `classic.SessionStart`, so the saved count appears at launch and again after `/clear`, `/resume`, or `/branch`. `count` is an atom, and `update` is imported from `'claude-code'`.

```javascript
async function loadCount($) {
  const saved = Number((await $.store.get('count')) ?? 0)
  await update($, count, () => saved)
}

on('session.start', async ($, e, next) => {
  await loadCount($)
  return next(e)
})

on('classic.SessionStart', { source: ['clear', 'resume', 'fork'] }, async ($, e, next) => {
  await loadCount($)
  return next(e)
})
```